**Both thinking styles succeed on Claude Opus 4.6. Does it matter which I pick?** *I tested `"adaptive"` and `"enabled"` and neither one errored.*

Pick `"adaptive"`. Wherever a Claude model accepts both values for `thinking.type` in the Messages API, adaptive is the recommended one. Three models are in that position: Claude Mythos Preview, Claude Opus 4.6, and Claude Sonnet 4.6.

The two types work differently. With `"adaptive"`, Claude determines whether and how much to think. With `"enabled"`, called extended thinking, Claude thinks against the token budget you set in the required `budget_tokens` field, and that mode is deprecated.

```json
{"thinking": {"type": "adaptive"}}
```

Send the field explicitly on Claude Opus 4.6 and Sonnet 4.6, because both leave thinking off when it's absent. Claude Mythos Preview thinks adaptively by default.